**As far as I know, `client.Post` in Anthropic's Go SDK only hands back an `*http.Response`, so decoding the JSON is my job. Right?**

No, `*http.Response` is one of four options. When you call an undocumented endpoint, the variable you pass as `&result` may be any of these:

- a `[]byte`
- an `*http.Response`
- an object that `encoding/json` can deserialize
- a model defined in the library

Your own struct qualifies under the third option, as in this example with a made-up field:

```go
var params map[string]any
var result struct {
	Name string `json:"name"`
}
err := client.Post(context.Background(), "/unspecified", params, &result)
if err != nil {
	// ...
}
```

Whichever type you declare, pass its address and check the returned error.